Managed Agents resources in the Anthropic Terraform provider (beta) include `anthropic_beta_agent`, which bundles a model, a system prompt, and tools, and `anthropic_beta_environment`, which describes where those tools run. They carry a requirement beyond the provider's general ones of Terraform 1.11 or later and the `ant` CLI: the organization must have access to Claude Managed Agents. The condition is specific to this group of resources.